`user` and `managed` are the only roles that the Admin API's `POST /v1/organizations/users/{user_id}` can give a Claude Enterprise member. A `user` is a standard member, and a `managed` member gets permissions from the custom roles attached to their groups. The administrative roles are `owner`, `membership_admin` and `primary_owner`. A request that assigns one of them returns 400, and so does a request that changes a member who already holds one. Those roles are managed in claude.ai organization settings.